**Getting Claude's HR commands and skills set up**

To give Claude slash commands and skills for people operations, a user begins by registering the marketplace that hosts them:

```bash
claude plugin marketplace add anthropics/knowledge-work-plugins
```

With the marketplace added, the next step is to install the plugin, written as its name followed by `@` and the marketplace name:

```bash
claude plugin install human-resources@knowledge-work-plugins
```

What these two steps install is `human-resources`, which Anthropic's README calls the HR Plugin.